When tasks in a project have to happen in a certain order, an AI agent needs a way to record that sequence. Task dependencies serve this purpose, and they can come with automatic blocking and unblocking of tasks. Both are among the key features of Saga — Project Tracker for AI Agents, a SQLite-backed tracker that is offered as a plugin in the Claude marketplace.